Permanently deleting a vault on Claude's API platform takes its stored credentials with it: they are deleted together with the vault. Archiving is recorded separately, as `platform_vault_archived`. For the permanent case, the Compliance API feed returns an activity whose `vault_id` (for example "vlt_01HX...") names the vault that was deleted, and that activity has the type `platform_vault_deleted`. The `activity_types[]` query parameter can narrow the feed to it:

```
GET /v1/compliance/activities?activity_types[]=platform_vault_deleted
```